A Python Agent SDK app may see `max_output_tokens` in `AssistantMessage.error` even though the Python type never mentions it. The Claude Code CLI can emit such extra values and the SDK forwards them unchanged, so handle them as `unknown`. For the complete set, the TypeScript `SDKAssistantMessageError` type is the reference. The six values that Python declares belong to the Literal named `AssistantMessageError`.

```python
LISTED = {"authentication_failed", "billing_error", "rate_limit",
          "invalid_request", "server_error", "unknown"}
if message.error is not None:
    kind = message.error if message.error in LISTED else "unknown"
```